Claude Mythos 5.1, available to verified organizations only, bills five kinds of token usage at five rates, each per million tokens (MTok):

| Usage | Rate |
| :-- | :-- |
| Input | $10 |
| Output | $50 |
| 5-minute cache write | $12.50 |
| 1-hour cache write | $20 |
| Cache read | $0.25 |

The last three rows apply to prompt caching. The cache read figure is specific to this model's price, since read rates vary across Claude models.